**Reading the Numbers in the Lokalise Case Study**

The case study on claude.com about Lokalise, a localization platform that uses Claude in its AI translation engine, reports several percentages. They measure different things, and this guide keeps them apart. Post-editing, a term used below, means manual editing of a translation after the AI has produced it.

| Figure | What it measures | Scope |
|---|---|---|
| 82.6% | AI suggestion acceptance rate | Claude 3.5 Sonnet, which outperformed other frontier models |
| Over 80% | Translations ready to publish without post-editing | Lokalise AI translations |
| 80% | Cost savings for customers | Compared to traditional translation methods |
| Up to 5% | Increase in translations ready to publish without post-editing | Selected language pairs, against Lokalise's baseline using other models |

The 82.6% figure is the one attached by name to a single model version. The figure of over 80% describes Lokalise AI translations, which the case study says met human translation quality standards. The cost savings came from reducing the need for manual review.

Two limits belong to the 5% figure. It is an upper bound, and it applies to selected language pairs, meaning particular combinations of source and target language. It was observed after Lokalise added Claude to its set of models.

Lokalise CMO Etgar Bonar tied the quality figure to customer behavior and attached a condition to it: "Our customers can now enter new markets faster using AI translations because they trust that with proper context provided to our AI engine, they'll see human-like quality for at least 80% of their translations." His claim depends on the engine receiving proper context.